A network team and a platform team preparing an MCP tunnel for Claude Enterprise tend to ask different questions. When the network team asks which hostnames and ports are involved, or about settings for a forward proxy, the answers fall under the tunnel's network requirements. When the platform team asks about Helm chart values or proxy settings, the answers fall under the tunnel's configuration.